Researchers in a university lab have started passing around add-on packages for the Claude desktop app, some of them half-finished experiments that break and generate tickets. Lab technician Ines wants to keep add-ons available but accept only signed ones.

Those add-ons are desktop extensions, and Claude Desktop on 3P (third-party deployments) controls them with two managed-configuration keys in the Connectors category. `isDesktopExtensionEnabled` ("Allow desktop extensions") governs whether extensions are allowed, and `isDesktopExtensionSignatureRequired` ("Require signed extensions") governs the signing requirement. Ines allows extensions with the first key and requires signatures with the second.

She has several ways to deliver them. Both keys also work with the Admin Console, and unless a label in a key's entry says otherwise, it can be placed in an MDM (mobile device management) profile or the local configuration file, or returned from a bootstrap server.